**A fingerprint that may differ tomorrow**

Someone inspecting Anthropic's tool calls to their MCP server could record the TLS fingerprint they observe and build a detection rule around it. That rule has no lasting basis: a software update on Anthropic's side can alter the value at any moment. For this reason, requests arriving from Anthropic's outbound IP addresses (the addresses Anthropic connects from) should never be identified by TLS fingerprint, whether JA3, JA4 or a similar scheme.